**Nutrient PDF Editor: Working on PDFs Inside a Claude Conversation**

Nutrient PDF Editor is a plugin listed in the Claude marketplace, at claude.com/marketplace/plugins/nutrient-pdf-editor, where an "Add to Claude" link is offered. Its one-line description reads: "View, annotate, fill forms, and redact PDFs directly from Claude." The longer description on the same listing also names highlighting and reviewing, so the full set of advertised tasks is viewing, annotating, highlighting, filling in forms, redacting and reviewing PDF files.

Two claims in the marketplace listing describe how the plugin fits into a chat. The first concerns display. A component called the Nutrient Web Viewer renders inside the conversation, and the listing gives the purpose as letting the user and Claude "share the same view" of the PDF.

The second claim concerns saving. According to the listing, "every edit saves straight back to the file on your machine, without leaving the chat." The destination of a change is therefore the user's own local file, and the user stays in the conversation while it happens.

The plugin provides 16 tools. Four of them deal with the document and the view: `open_document` and `close_document` for opening and closing a PDF, and `get_view_state` and `set_view_state` for the view state. The other twelve cover searching and reading, annotations, and form fields.